**Going the raw IP route for a private MCP server on self-hosted Claude Managed Agents. The cert only has the hostname on it. Will that do?**

It won't. When you reach a Model Context Protocol (MCP) server by private IP address, its certificate must include that address. With a suitable certificate in place, there are three steps:

1. Add the address to `mcp.allowed_hostnames`.
2. Apply the change.
3. Use the address in the agent's MCP server URL.

```yaml
mcp:
  allowed_hostnames:
    - 10.8.0.12
```

Before listing it, consider the other MCP servers on your allowlist. They can redirect requests to any address that you list, so add one only if you trust them. This route is intended for servers outside `10.0.0.0/8`, `172.16.0.0/12`, and `192.168.0.0/16`, or whose DNS records you don't control.